**Q: I'm setting up Claude Code cloud sessions for the first time. What happens if my setup script fails, and will my scheduled tasks have my plugins?**

Claude Code 2.1.314 changed both. Cloud sessions started from the web, desktop and mobile apps now start even when a setup script exits with an error, where earlier they failed to start. A running session is therefore not proof that your setup script succeeded. On the second point, the release improved scheduled tasks: runs in Anthropic's cloud now load the plugins that are enabled on your claude.ai account. A plugin enabled on that account is loaded when the scheduled task runs there.